Esc and Ctrl+C do different jobs in the terminal view of `ant beta:sessions connect` (`ant` CLI 1.32.0 or later). Esc acts on the Claude Managed Agents session by interrupting the agent while it is running. Ctrl+C acts only on your connection: it detaches the terminal, and the session carries on. Ctrl+D detaches as well, provided the input line is empty. Running the command again with the same session ID loads the session's full history.